The server certificate in the "Your own server certificate" option of a Claude Enterprise MCP tunnel consists of `tls.crt` and `tls.key`. Issue it directly from the self-signed root certificate authority (CA) dedicated to the tunnel, and have it meet all the server certificate requirements. For its names, take the domain from the tunnel's page and choose one of these forms:

* The wildcard `*.<your-tunnel-domain>`
* The hostname of each route, such as `docs.abc123.tunnel.anthropic.com`